Neither HIPAA nor, in general, zero data retention (ZDR) eligibility extends to async tools in Claude Managed Agents, the beta feature that lets an agent work during tool calls. ZDR has a single exception, for self-hosted Managed Agents under Legacy ZDR. The HIPAA ineligibility applies to all Managed Agents sub-features. Sessions are stateful resources, and a session's transcript persists until you delete it.